**Q: Am I right that monday.com thinks capable agents aren't enough to get companies past the pilot stage?**

That matches monday.com's view. Its team, in Anthropic's August 20, 2026 article about the company's agent-first rebuild, says adoption depends on trust as much as it does on capability. The reasoning is that product-market fit rests on users being confident and prepared to let agents into how work actually gets done. monday.com names four things that it says determine whether agents move beyond pilot programs and into production: governance, permissions, transparency, and reliability.